**I'm new to administering Claude. If we block labels for the Microsoft 365 connector, could that affect someone in our Microsoft tenant who isn't part of our Claude organization?**

It could. With Claude's sensitivity label blocking, a public beta announced November 18, 2026 for Enterprise plans, the Microsoft Purview labels an organization blocks apply to everyone who uses Claude's Microsoft 365 connector with an account from that organization's Microsoft tenant. That includes people outside the Claude organization. For the connector, the scope follows the Microsoft tenant account, not Claude organization membership.